**My MCP server has a tool that draws charts. How do I get the actual picture through the Claude Messages API?**

Turn on the version of the MCP connector that supports images. The MCP connector is a beta feature that lets the Messages API call tools on remote Model Context Protocol (MCP) servers without a separate MCP client. For tools that return charts, screenshots or other images, send `mcp-client-2026-11-21` as the only MCP beta header on the request:

```
anthropic-beta: mcp-client-2026-11-21
```

Claude then receives each image, and the response carries it back to you too, except where the API leaves an image out (for example, when the tool reports an error). Don't add a second `mcp-client` header next to this one, because that combination returns a 400 error. Beta headers for other features can still go along, separated by commas.